**Where a published artifact's browser-tab icon comes from**

A single short, generic word decides which icon a hosted artifact page shows in the browser tab; `map` and `chart` are examples. With the TypeScript Agent SDK's `Artifact` tool, that word goes in the `icon` field. It belongs on the first publish: when updating, Claude leaves it out, and the artifact keeps the icon already stored. The similarly named `favicon` still appears in the `ArtifactInput` type but is deprecated, and Claude does not send it.

```json
{ "file_path": "routes.html", "icon": "map" }
```

Publishing is unavailable to sessions authenticated with an API key, and the tool is off unless enabled in Agent SDK sessions.